The owner of a six-person design studio is about to let an AI agent work inside the studio's project tools. She has no security department and wants to know the least she can responsibly do.

In Anthropic's guide "Zero Trust for AI Agents", that level is the Foundation tier, the first of three (Foundation, Enterprise and Advanced). The guide defines it as the minimum viable security appropriate for smaller deployments or initial implementations. It is the entry point into solid Zero Trust agentic practices and lays the groundwork for future risk mitigation.

Foundation might meet an organization's risk tolerance on its own, depending on size and needs. The guide warns, though, that for most it will only satisfy the risk requirements of small businesses and teams. A studio of six fits that description, while an organization operating at significant scale is told to aim for Enterprise.